**"It runs on Google Cloud" is half an answer**

A freelancer takes over a TypeScript tool that writes grant-application drafts for a youth orchestra. The handover email says only that Claude is reached through Google Cloud. Before installing anything, he asks who manages the offering, because the answer decides the client.

Claude has two TypeScript clients for Google Cloud. For Claude Models on Google Cloud (Google managed), the client is `AnthropicVertex`:

```bash
npm install @anthropic-ai/vertex-sdk
```

For Claude Models on Google Cloud (Anthropic managed), the client is `AnthropicGoogleCloud`, which is in beta:

```bash
npm install @anthropic-ai/google-cloud-sdk
```

The orchestra's treasurer replies that theirs is the Anthropic-managed one. The freelancer installs `@anthropic-ai/google-cloud-sdk`, notes the client's beta status in his handover file, and supplies the workspace ID through the `workspaceId` constructor option or the `ANTHROPIC_GOOGLE_CLOUD_WORKSPACE_ID` environment variable.